From a shell script on a workshop laptop, a cabinetmaker wants Claude Opus 5.6 to reason through a plywood cut list. There is nothing to install but curl, and the script needs a complete request that works.

The Claude API's Messages endpoint takes a plain POST to `https://api.anthropic.com/v1/messages`. It needs the `Content-Type`, `x-api-key` and `anthropic-version` headers; a key scoped to a whole organization also needs `anthropic-workspace-id`. In the body, `thinking` selects adaptive thinking with a summarized display, and `output_config.effort` sets the depth:

```bash
curl https://api.anthropic.com/v1/messages \
  -H "Content-Type: application/json" \
  -H "x-api-key: $ANTHROPIC_API_KEY" \
  -H "anthropic-version: 2026-10-21" \
  -d '{
    "model": "claude-opus-5-6",
    "max_tokens": 16000,
    "thinking": {"type": "adaptive", "display": "summarized"},
    "output_config": {"effort": "high"},
    "messages": [{"role": "user", "content": "Fit six 30x60 cm shelves on one 122x244 cm sheet."}]
  }'
```

Claude Opus 5.6 always thinks, and its effort defaults to `medium`, so `high` raises it.